A finance manager at a small import business keeps the company's money with Airwallex and spends part of each morning clicking through screens to get routine work done. She already uses Claude for drafting and wonders whether she could simply type what she wants done in the account.

The Claude plugin marketplace lists a plugin aimed at this, called Airwallex AgentOS. According to its listing, the plugin brings Airwallex's global financial infrastructure to Claude. The listing describes the way of working in one phrase: "Orchestrate actions across your account in plain language". For the finance manager, that means describing a task in ordinary words and having the actions coordinated across her Airwallex account.

She can find it at claude.com/marketplace/plugins/airwallex-agentos, where the listing also links to the plugin's source. The description of what it does is the listing's own claim.